The Files API is not available as an input source for Claude on `bedrock-runtime`, Amazon Bedrock's endpoint for the `InvokeModel` and `Converse` APIs. The same holds for URL sources, where an image or document is given to Claude by its web address. The limit concerns these ways of supplying input: PDF support itself is available on Bedrock through both APIs.